**`current_names` in a `repository_renamed` error**

The `current_names` field, found at `error.details.current_names`, pairs each former repository name with the name GitHub uses now. It accompanies the `repository_renamed` error, which Update Bundle Repositories returns with status `400` when a Claude Tag Bundle's list includes the old name of a renamed repository. If `acme/web` became `acme/storefront`, the field maps the first to the second. Put the current names into your list and repeat the request. The Claude Tag API is in beta, and only Claude Enterprise organizations have it.